The Claude Desktop notice "Claude may stop connecting to some older servers", an advance warning of a security change, can be dismissed by the user in two clicks at most. If the **Details** window is open, click **Done** first. Then click the **X** on the notice at the top of the app. Dismissal isn't necessarily permanent, because the notice can return, for example after an app update. These steps apply to Claude for Government and Claude Desktop on third-party (3P).